`RoleDigest` is a parameter of the Enterprise Frontier Safeguards (EFS) CloudFormation storage template. It is 20 lower-case hexadecimal characters and belongs to one combination of organization ID, user profile ID and bucket name. Compute it in bash or zsh:

```
printf %s 'anthropic-efs:<OrganizationId>:<UserProfileId>/<BucketName>' | sha256sum | cut -c1-20
```

With no user profile ID, drop `<UserProfileId>` together with the colon in front of it. A Mac lacking `sha256sum` can use `shasum -a 256`. Any other value leaves Anthropic unable to find the stack's IAM roles.